A teacher running a makerspace evening wants two quick, visible reactions to show visitors on a pocket-sized gadget that is paired with a laptop. The gadget runs the example desk pet from Anthropic's claude-desktop-buddy repository, which connects to Claude Cowork and Claude Code over Bluetooth Low Energy.

Two of the pet's seven states respond directly to what a person does. Shaking the stick, the M5StickC Plus board that runs the firmware, triggers `dizzy`, with spiral eyes and wobbling. Approving a permission prompt in under 5s triggers `heart`, with floating hearts.

For the first demonstration, the teacher shakes the device while it is on its normal screen, since the controls list no shake action during an approval. For the second, he waits for an approval prompt to appear and presses button A on the front, which approves, before five seconds have passed.